Before launch, the engineer behind a chess-club tournament manager estimates input tokens for its maintenance agent on `claude-opus-5-6`. She has counted the conversation text, but her test requests come out larger once Claude is allowed to ask for shell commands.

Part of the gap is the Claude bash tool's definition. On Claude 4.7 and later models and on Claude Mythos Preview, it adds 325 input tokens to each request that includes it:

```python
tools=[{"type": "bash_20250124", "name": "bash"}]
```

That Python SDK line looks tiny, yet across 1,000 requests it accounts for 325,000 input tokens. The 325 figure is not the whole fixed overhead. A per-model tool use system prompt applies whenever any tool is present, and it comes on top of the definition, so her estimate needs both items. Claude 4.6 and earlier models use a different figure, 244 tokens.